Every Monday, an agronomist at a seed company exports trial results to a spreadsheet and pastes chunks of it into a prompt for Claude. The results are already searchable through a Model Context Protocol (MCP) server that a colleague wrote, but that server is private to the company network, so Claude has no route to it.

This missing route is the problem that MCP tunnels address. An MCP tunnel gives Claude a path to a private MCP server, such as one that fronts an internal knowledge base you want Claude to search. With a tunnel in place, Claude can use the seed company's server where it already runs.

For an app built with the Messages API or Claude Managed Agents, the developer requests access to the Claude Platform research preview. For colleagues working in claude.ai, MCP tunnels are available in Claude Enterprise through the organization's Anthropic account team.